Developers running self-hosted Claude Managed Agents environments on Claude Platform on AWS, or on Claude Models on Google Cloud (Anthropic managed), should check one limit before planning for an agent to carry notes between sessions. The public beta feature that keeps text documents across sessions and attaches through a session's `resources[]` array is unavailable in those self-hosted setups. That feature is the memory store, resource type `memory_store`.